Sometimes a developer wants a thorough vulnerability search at a moment of their choosing, over an entire repository or just one diff, with findings that were independently reviewed and patches to go with them. In Claude Code, that on-demand multi-agent deep scan comes from the Claude Security plugin. The developer picks which findings become patches, then reviews and applies those patches. The scan is meant only for code the developer owns or is permitted to test.